A student training for the USAMO asks for her proof to be checked. A bare "wrong" would not help her, so she wants to know what the report will contain.

In the math-olympiad skill from `anthropics/claude-plugins-official`, the verifier, a fresh agent that attacks the proof, returns this format:

```
**Verdict**: HOLDS | HOLE FOUND | UNCLEAR

**If HOLE FOUND**:
- Location: [quote the problematic step]
- Pattern: [which check fired, or "other"]
- Why it breaks: [specific]
- Fixable?: [yes with X / no, fundamental]
```

The verdict is one of three values. When it is HOLE FOUND, four more fields follow: a quotation of the faulty step, the failure pattern that caught it (or "other"), a specific explanation of the break, and whether it can be fixed. If verification finds a hole, the hole report is what the skill passes to a reviser agent.